Tomás looks after the Windows PCs of an accounting office on a Team plan. He wants a short script that gives Claude Desktop the same update behavior for everyone who uses a given computer.

Machine-wide system policies suit this. They're open to administrators on Team or Enterprise plans, and the machine-wide level (HKLM) is the recommended one. In PowerShell he first creates the registry key, then writes Boolean and integer policies as DWord values:

```powershell
New-Item -Path "HKLM:\SOFTWARE\Policies\Claude" -Force
Set-ItemProperty -Path "HKLM:\SOFTWARE\Policies\Claude" -Name "disableAutoUpdates" -Value 0 -Type DWord
Set-ItemProperty -Path "HKLM:\SOFTWARE\Policies\Claude" -Name "autoUpdaterEnforcementHours" -Value 72 -Type DWord
```

The value 0 for `disableAutoUpdates` keeps automatic updates on, and 72 is the number of hours before Claude is forcefully restarted to apply a prepared update. Once this key holds any value, Claude Desktop doesn't read the per-user key `HKEY_CURRENT_USER\SOFTWARE\Policies\Claude`.